**The Claude GitHub App can’t reach this repository** appears in the developer portal for Anthropic's directory when a plugin's private repository doesn't have the Claude GitHub App installed and connected to your Claude organization. The portal needs the app in place to read a private repository. An **Install the Claude GitHub App** link comes with the message. Install the app, then validate the plugin again.